**`its session.start ran again in a fresh copy`**

This Claude Code line starts with a mod's name and names a `$.prompt.submit`, `$.command.run`, or `$.agent.spawn` call:

```
first-mod: its session.start ran again in a fresh copy; the $.prompt.submit call it had already made was not made again
```

Claude Code loaded the mod's module again, for example after the hooks worker (the thread that installed mods share) crashed and was replaced, and the new copy's `session.start` hook ran. The named call resolved with the result of its first run, and the rest of the hook ran as usual. Nothing needs fixing. Before v2.1.292, the call ran a second time.